Cleanup code that deletes unanswered tool calls before sending a conversation should leave a refused, handed-over turn alone. The Claude API already passes over a call that has no result when a `fallback` block, marking the switch to another model, comes later in that `assistant` message. Such a call stays in the request and must never be executed. Superseded text stays too, and only the user's display loses it. Returning complete blocks untouched is a requirement of Resumable Messages, the beta feature behind the `resumption-2026-10-08` header.